Throwing from middleware in the Anthropic PHP SDK normally delivers that same exception to the calling code, with two special cases. To have the SDK repeat the attempt, throw `Anthropic\Core\Exceptions\RetryableException`; after retries run out, the caller receives it as thrown. If the caller instead sees `APIConnectionException` after a middleware failure, the middleware may have thrown a PSR-18 `ClientExceptionInterface`, which the SDK counts as a connection error.